**Q: I flipped on "Access all my projects" in Claude Duet's settings to try it out. If I flip it back off, does everything return to how it was?**

It doesn't. Projects that the switch opened stay open after you turn it off.

Here is what **Access all my projects** does for Claude Code Projects (public beta): Claude in your projects becomes able to access your other projects. That includes some projects whose **Let Claude access this project from elsewhere** setting shows as off, either because you never changed it or because you turned off access to them in Claude Duet. An "off" display therefore doesn't guarantee the switch skips that project. Access between projects is available on Pro, Max, and Ultra plans.